The household-review-pack skill, part of the Zocks Advisor Intelligence plugin for Claude, prepares an annual or semi-annual review of a household from the last 12 to 24 months. The review compares the household's goals then with its goals now and covers what changed in its finances and its life, the decisions taken and the commitments made. It cannot be run unless the Zocks MCP connection is in place.